A JSON body with the following ten fields describes one organization invite on the Claude API:

```json
{
  "id": "invite_015gWxCN9Hfg2QhZwTK7Mdeu",
  "accepted_at": "2019-12-27T18:11:19.117Z",
  "created_by": {
    "type": "user_actor",
    "user_id": "user_01WxYzAbCdEfGhJkMnPqRsTu"
  },
  "email": "user@example.com",
  "expires_at": "2024-11-20T23:58:27.427722Z",
  "invited_at": "2024-10-30T23:58:27.427722Z",
  "rbac_group_ids": [
    "string"
  ],
  "role": "admin",
  "status": "pending",
  "type": "invite"
}
```

Three fields hold timestamps, and the rest are `id`, `created_by`, `email`, `rbac_group_ids`, `role`, `status` and `type`. This body is the example 200 response of the Get Invite endpoint, which retrieves an invite by its ID.